A researcher who can't use Claude Science (beta) in chat, but can use it in Cowork on their own computer, may belong to an organization that has zero data retention, or ZDR, for Claude Code. That arrangement blocks the research tools in chat and leaves Cowork as the route. The organization should know that ZDR does not extend to Cowork sessions. The Cowork route is also closed if HIPAA compliance is enabled too, or if a customer-managed encryption key is applied to some workspaces but not all of them.